**TS v1, gateway in front of Claude. Config?**

*Gateway wants a token. Claude API behind it wants a key. `@anthropic-ai/sdk` v1.*

Leave `authToken` as it is, stop passing `apiKey`, and put the key in `defaultHeaders`:

```typescript
const client = new Anthropic({
  authToken,
  defaultHeaders: { "X-Api-Key": apiKey }
});
```

The token travels in `Authorization` for the gateway to check, and the key travels in `X-Api-Key` for the Claude API. Passing `apiKey` and `authToken` together would throw a `TypeError` in v1, which targets API version `2026-10-21`.

One change belongs to whoever runs the gateway: it must strip its `Authorization` header before it forwards the call, because the Claude API expects a single credential on each request.